Whether an issue is a launch-stopping P0 blocker or only an FYI depends on the company, so `/launch-review` and `/is-this-a-problem` in Anthropic's product-legal plugin need that line set for them. It is drawn from the user's answers on leadership's place along a conservative / middle / aggressive scale, on categories that differ (such as aggressive on pricing experiments, conservative on anything children-touching), and on a "get it right before we ship" or "move fast and defend later" posture that may change by product area. Those are the risk-appetite questions of `cold-start-interview` in anthropics/claude-for-legal.